A secondhand bookshop turns staff jottings into condition notes with Claude Haiku 4.5. The prompt includes samples, but they were copied from a listing for new books, they all describe flawless copies, and they sit in the same paragraph as the rules.

Examples placed in a prompt (few-shot prompting) work well with current Claude models, which are Claude 4.6 and later and Claude Haiku 4.5, when they have three qualities. They are relevant, mirroring the real use case closely. They are diverse, covering edge cases. They are structured, with each one in an `<example>` tag and the group in `<examples>`, so that Claude can tell them from instructions.

```xml
<examples>
  <example>Good. Spine creased, pages clean.</example>
  <example>Fair. Ex-library copy, stamps on endpapers.</example>
  <example>Poor. Volume 2 of 3 only, water damage throughout.</example>
</examples>
```

These samples concern used stock and include the awkward cases of a library discard and an incomplete set.